**Review notes: a retry queue that kept missing its fallback credit**

A team sent requests to claude-opus-5-5 on the Claude API and put refused requests into a background queue, which retried them on a permitted fallback model. They expected fallback credit, the beta in which a token from the refusal earns a cache credit on the retry. Sorting the retries revealed four groups.

**No token.** One code path omitted the `fallback-credit-2026-07-01` beta from the first request, so its refusals lacked the token field. Adding the beta there fixed it. Other refusals held `null`, whose most common cause is a request that read nothing from the cache. Either way, a refusal without a token is retried without one.

**Too late.** Jobs that waited more than 5 minutes failed with `fallback_credit_token: has expired; retry without it`. The worker now resends such jobs without the token, and refused requests move to the front of the queue.

**Success without credit.** Some retries succeeded, yet the cache was billed as a write. Nobody had looked at `usage.fallback_credit.status`. Where it was `not_applied`, the `reason` field named the check that failed. A corrected retry can often still redeem the token within the 5 minutes, so the worker now reads both fields at once.

**Credit plus writes.** The remaining retries showed `redeemed` and still had cache write charges. This wasn't a defect. The credit covers only the part that the first model read from its cache, so a redeemed retry can include billed writes.